Who uploaded a file, who changed a project, and when did an administrative action take place? Questions of this kind, along with ones about authentication and chat creation, are answered by the Activity Feed of Anthropic's Compliance API. A question about the wording of a prompt or a model's reply is not, because the feed never captures that text. Administrative and resource events from Claude Console workloads and from API-key-authenticated Claude API workloads also show up there.